Three things characterize one platform's approach to serving custom tools, the tools your code executes, from a Managed Agents (beta) self-hosted sandbox. The worker is code you author. It uses Google Cloud credentials rather than an environment key. And it should report the result of every custom tool by sending a `user.custom_tool_result` event. The platform where these rules apply is Claude Models on Google Cloud (Anthropic managed).